Deciding what to bid on a line, checking whether a price is competitive and finding out how much gets paid for a product are all pricing questions in Chilean public procurement. The Masnet plugin in the Claude marketplace has a skill for them, one that analyzes prices and the market with Masnet. It is called masnet-mercado-y-precios.